`ClientSecret` is set one level below `ClientID` when the Anthropic Go SDK (beta API) creates an MCP OAuth credential in a Claude Managed Agents vault. `ClientID` is a direct field of the credential's `Refresh` struct. The secret is a field of `anthropic.BetaManagedAgentsTokenEndpointAuthPostParam`, reached through `TokenEndpointAuth` and its `OfClientSecretPost` variant.

```go
refresh := anthropic.BetaManagedAgentsMCPOAuthRefreshParams{
    TokenEndpoint: "https://slack.com/api/oauth.v2.access",
    ClientID:      "1234567890.0987654321",
    Scope:         anthropic.String("channels:read chat:write"),
    RefreshToken:  "xoxe-1-...",
    TokenEndpointAuth: anthropic.BetaManagedAgentsMCPOAuthRefreshParamsTokenEndpointAuthUnion{
        OfClientSecretPost: &anthropic.BetaManagedAgentsTokenEndpointAuthPostParam{
            ClientSecret: "abc123...",
        },
    },
}
```